**Comparing the two kinds of tools in the PandaDoc connector for Claude**

The Claude Marketplace lists PandaDoc as a connector for creating, sending, signing and tracking documents, and its listing says documents can be created, sent and tracked for signature straight from a Claude conversation. The listing names eleven tools, the individual operations that the connector makes available to Claude. Every name begins with `pandadoc_documents_`. Judged by their names, the tools fall into two groups.

Five tools act on documents by creating, changing or sending them:

```
pandadoc_documents_create
pandadoc_documents_create_from_markdown
pandadoc_documents_update
pandadoc_documents_send
pandadoc_documents_status_change
```

Six tools read or find documents:

```
pandadoc_documents_status_get
pandadoc_documents_details_get
pandadoc_documents_summary_get
pandadoc_documents_content_get
pandadoc_documents_list
pandadoc_documents_search
```

A few patterns make the names easier to remember. Creation has two entries, a plain `pandadoc_documents_create` and a variant ending in `_from_markdown`. Status shows up on both sides: `pandadoc_documents_status_get` belongs with the reading tools, while `pandadoc_documents_status_change` belongs with the tools that alter a document. Four of the six reading tools end in `_get`, and they are named for status, details, summary and content. The remaining two, `pandadoc_documents_list` and `pandadoc_documents_search`, are the finding tools. The first group corresponds to the creating and sending parts of the listing's description, and the second corresponds to tracking.